Kenji runs the tooling for a sales team. In his in-chat contact list, clicking a person should tell Claude who was chosen, while changes such as the current sort order should reach Claude without adding lines to the chat.

An MCP app widget, the iframe component covered by the `build-mcp-app` skill in the `mcp-server-dev` plugin, has one method for each case. `app.sendMessage` injects a message into the conversation, and the skill calls it the typical "user picked something, tell Claude" path. `app.updateModelContext({...})` updates context silently with no visible message, and is meant for state Claude should know about that shouldn't clutter the chat. Kenji uses the silent method for the sort order and this for the click:

```js
function onPick(contact) {
  app.sendMessage({
    role: "user",
    content: [{ type: "text", text: `Selected contact: ${contact.id}` }],
  });
}
```